**`"role": "system"` inside the `messages` array**

`"role": "system"` marks a message as a mid-conversation system message, which the Claude Messages API accepts only on models that support it. Such a message delivers a system instruction partway through a conversation. It goes directly after a user turn, and it stays in that spot in every later request. Its authority equals that of the top-level `system` field, and the prompt cache for the content ahead of it remains valid when it's added.

```json
[
  {"role": "user", "content": "Hello, Claude"},
  {"role": "assistant", "content": "Hello!"},
  {"role": "user", "content": "Can you describe LLMs to me?"},
  {"role": "system", "content": "From here on, keep replies brief."}
]
```